**Which wins: API key, exported token or active profile?**

*Juggling all three while doing interactive admin work on Claude Workload Identity Federation. I thought the active `ant` profile always decided.*

The profile doesn't decide once those variables are in play. If `ANTHROPIC_API_KEY` is set, both the Anthropic SDK and the `ant` CLI use the key and leave your `org:admin` token unused. Clear it before you start:

```bash
unset ANTHROPIC_API_KEY
```

After the key is gone and you have exported `ANTHROPIC_AUTH_TOKEN`, every SDK and CLI call from that shell sends the exported token, regardless of the active profile. Switching profiles therefore doesn't drop admin access in that shell while the variable remains exported, which is one reason to use a dedicated administration shell and clean up afterward.